**Code review: a file-writing tool for a streamed Claude API request**

The pull request adds this user-defined tool to a Python request made with `client.messages.stream(...)`. The request targets a recent Claude Opus model.

```json
{
  "name": "tool1",
  "description": "Writes text",
  "input_schema": {
    "type": "object",
    "properties": {"path": {"type": "string"}, "contents": {"type": "string"}},
    "required": ["path", "contents"]
  }
}
```

**Name.** `tool1` says nothing about the action. Tool names should be clear and descriptive, in the style of `send_email` or `search_database`, so please rename it `write_file`.

**Description.** Claude relies on this text when deciding whether to use the tool, and "Writes text" never says when a call is appropriate. Recent Opus models reach for tools more conservatively, and trigger conditions in the description measurably raise their should-call rate, meaning how often they call a tool when they should.

**Properties.** Neither `path` nor `contents` has a description, and each property should have one.

**Streaming.** The request is streamed and defines a user-defined tool, so the recommended default applies: set `eager_input_streaming: true`, which stops the API from buffering this tool's input. The field is set per tool, at the top level beside `name`, `description` and `input_schema`. Confirm first that the client can handle invalid JSON, because the field should stay off if it cannot.

Suggested version:

```json
{
  "name": "write_file",
  "description": "Write text to a file. Call this when the user asks to create or save a file.",
  "eager_input_streaming": true,
  "input_schema": {
    "type": "object",
    "properties": {
      "path": {"type": "string", "description": "Path of the file to write"},
      "contents": {"type": "string", "description": "Full file contents"}
    },
    "required": ["path", "contents"]
  }
}
```